Say the authorization server's metadata gives `/oauth/token` as its token path, and the server's route on a Claude Enterprise MCP tunnel is `auth`. Joining the route's hostname to that unaltered path yields `https://auth.abc123.tunnel.anthropic.com/oauth/token`. Claude will send client credentials and the token exchange to the token and registration URLs, so only two locations are allowed: under `tunnel.anthropic.com`, or a public `https://` address reachable by Claude whose scheme, host, and port match the sign-in URL's. The joined URL goes in **Token endpoint** under **Tunnel OAuth configuration**.